**Do the key-switch steps cover a stack built from Anthropic's CloudFormation template?**

*We use customer-owned storage on Amazon S3 with Enterprise Frontier Safeguards on Claude Platform. I found the procedure for moving a bucket to another encryption key and planned to run it against our template-deployed roles.*

That procedure wasn't written for your setup. It applies to IAM roles that you created with your own tooling. Anthropic's CloudFormation template sets the roles up for a single key and has no supported way to use another, and the same is true of Anthropic's Terraform file. If your roles have fixed names, such as `anthropic-efs-ingest`, don't register the same bucket again either: create a new bucket with the setup file. Enterprise Frontier Safeguards is in beta.